**Q: Claude Code shows a scary trust warning on a plugin I want. Has this one been flagged? There's also an extra line from my company at the end.**

The plugin hasn't been singled out. Any details pane opened from the **Discover** or **Marketplaces** tab of `/plugin` carries an identical warning, regardless of marketplace. It says plugins can run code on your computer with access to your files and shell, and that Anthropic doesn't control the MCP servers, files, or other software inside them and can't verify they'll work as intended or stay unchanged. Review the plugin yourself before installing.

The added line comes from `pluginTrustMessage`. When an organization sets that key in managed settings, Claude Code appends its text to the standard warning.